**Q: We left Code Review off for one of our repos in Claude Ship. That means no review charges can come from that repo, correct?**

That belief is mistaken. A Claude Approvals policy can start billed reviews even where Code Review is turned off. In Claude Ship, an admin turns on Code Review by repository in organization settings, but Claude Approvals has a separate trigger: it starts when a policy file, the approval policy your team writes, is merged to the default branch. The Claude Ship agents are billed on tokens through usage credits, separately from the plan's included usage. An Owner can turn Claude Approvals off.